**Q: Once the teacher has agreed on a focus, how does Claude's check-for-understanding skill for math go about building the questions?**

That work is Step 4, "Build the check," of the `k12-check-for-understanding` skill in Anthropic's k12-teacher-skills repository. The skill tells Claude to follow the build section of the subject file, which for math is `references/math.md`. The build has five parts: a coherence-map analysis, documented student errors prioritized against the confirmed learning component, the misconception-to-stem map, item design by rigor, and teacher-facing notes. A learning component is one of the separable ideas inside a standard, and the confirmed one is the focus the teacher approved in Step 3, before any building starts.